**We switched off certified queries in Claude Data, but the compliance settings call still shows a plugin ID for them. Did the change fail?**

The ID remaining there doesn't indicate a failure. In the response of the Compliance API's `GET /v1/compliance/organizations/{organization_id}/settings`, the string setting `claude_data_certified_queries_plugin_id` identifies the plugin chosen to store your organization's Claude Data certified queries. It keeps returning that ID when certified queries are turned off, and even after the plugin itself has been deleted.

That makes it unsuitable as an on/off signal or as proof that the plugin still exists. You get null in two cases: no plugin is chosen, or the chosen plugin's ID was not recorded. Because of the second case, null alone doesn't establish that no plugin was chosen.